**Our prompt template is constant and nobody has touched it, yet Claude API cache reads are zero. What can't I see by reading the source code?**

You can't see the bytes that actually get sent, and the prompt cache key is derived from the exact bytes of the rendered prompt. Three kinds of bug typically survive code review: serialization that isn't deterministic, a library that reorders keys or fields, and a value that holds steady within one request but changes between requests. Each looks fine when you inspect the code or a single payload. They surface once you log the full JSON of consecutive real requests, strip the `cache_control` markers, and diff adjacent pairs. The first difference within the shared prefix is the invalidator.